A freelance media buyer is deciding whether one tool can cover her Spotify work, which ranges from setting up accounts to uploading audio and building audiences. She wants an inventory of the parts before she installs anything.

The Claude marketplace listing for the Spotify Ads API plugin has a "What's included" list. It names six components:

- Spotify Ads API Reference
- account-admin
- ads
- assets
- audiences
- build-campaign

Two more entries follow. One is an agent named spotify-ads-request-builder, meant for translating an advertising task described in natural language into Spotify Ads API calls. The other is PreToolUse, described as "Runs before a tool call".

Her tasks map onto these names: account setup to account-admin, audio uploads to assets, and audience building to audiences.